Before starting a new job, a customer support lead named Renée is closing old accounts, and her personal Claude account is next on the list. She earned three completion badges in Claude Academy with it and thinks of Academy as a separate site that will keep them.

It won't. A learner's Academy identity is their Claude account, and deleting the Claude account also deletes its Claude Academy data. Any badge worth keeping has to be saved first.

Renée goes to Your learning at academy.claude.com, opens each badge, and chooses **Download PDF** to store a copy on her laptop. Only when all three files are saved does she delete the Claude account.